A support engineer begins every chat by typing, "Only read tickets, never send replies to customers." He repeats the line because his help desk integration can do both, and today he only wants summaries.

Claude has a control for this. The help desk is attached through a custom connector to a remote MCP (Model Context Protocol) server, which gives Claude a set of tools it can invoke. In the "Search and tools" menu, he can disable any tools that are not relevant to the current conversation or that he does not want Claude to be able to invoke. He turns off the tool that sends replies and leaves the reading tools on. To switch a whole connector on or off for one conversation, he uses the "+" button at the lower left of the chat, then "Connectors," and flips its toggle.